**Describing one remote MCP server to an agent**

Three values describe a remote Model Context Protocol (MCP) server to an agent. The server's endpoint, at most 2,048 characters long, goes in `url`. A label of 1 to 255 characters that no other server on the agent shares goes in `name`. The fixed string `"url"` goes in `type`. None of them may be omitted. Together they form one entry of the `mcp_servers` array in Claude Managed Agents (beta), except that Amazon Bedrock uses AgentCore Gateways in place of URLs. In Python:

```python
mcp_servers=[
    {
        "type": "url",
        "name": "github",
        "url": "https://api.githubcopilot.com/mcp/",
    },
]
```